**Q: We hold some less common chains: Stellar, Ripple, Cardano, NEAR, TON, Algorand. How does the TRES upload skill decide whether those addresses look valid?**

It relies on prefixes, suffixes, lengths and encodings. In the TRES Finance plugin for Claude Code, the `tres-wallets-upload` skill requires a STELLAR address to start with `G` and be 56 characters, and a RIPPLE address to start with `r` and be 25–34 characters. CARDANO addresses start with `addr1` and must be longer than 50 characters.

NEAR has two accepted forms: an address ending in `.near`, or 64-character hex. TON addresses start with `EQ` or `UQ` and are 48 characters. ALGORAND addresses are 58 characters of uppercase Base32. The skill tells Claude to apply these rules to on-chain wallets only, skipping them for exchanges.